**Deleting, archiving, labeling and subscribing in the Linear GraphQL API**

*Q: Before I run this cleanup script: `issueDelete` only sends a Linear issue to the trash, doesn't it?*

It does. The linear-api skill's reference in the anthropics/claude-tag-plugins repository describes `issueDelete(id)` as a soft delete that moves the issue to trash. Archiving is a separate operation: `issueArchive(id)` archives an issue and `issueUnarchive(id)` restores it. A few other per-issue mutations may be useful in a cleanup script. `issueAddLabel(id, labelId)` and `issueRemoveLabel(id, labelId)` toggle one label on an issue, while `issueSubscribe(id, userId)` and `issueUnsubscribe(id, userId)` manage a user's subscription to it.